# Troubleshooting MCP Registry publishing errors

Three error messages can appear when you publish a Model Context Protocol (MCP) server to the MCP Registry with the `mcp-publisher` CLI. One concerns the package, one the login token and one the server name. The Registry is in preview, which means breaking changes or data resets may occur before general availability.

## "Registry validation failed for package"

**Where to look:** the package that `server.json` points to.

**Fix:** make sure the package carries its ownership-verification marker. No single marker works everywhere, because each package type has its own. An npm package keeps it in `package.json`, while PyPI and NuGet packages keep it in the README.

## "Invalid or expired Registry JWT token"

**Where to look:** your login session.

**Fix:** authenticate again. With GitHub-based authentication, repeat the login command, visit the link that it prints, enter the code and authorize the application:

```bash
mcp-publisher login github
```

Then run `mcp-publisher publish` once more.

## "You do not have permission to publish this server"

**Where to look:** the `name` property in `server.json`.

**Cause:** the way you authenticated doesn't fit the namespace format of that name. The namespace is the prefix of the server name.

**Fix:** bring the two into agreement. After a GitHub login, the name has to begin with `io.github.your-username/`, as in `io.github.my-username/weather`. Repeating the same GitHub login leaves the mismatch in place, so correct the name or authenticate with a method that suits it.